Three months of notice in the changelog, a compiler no younger than six months, and a minor release as the only vehicle: these are the rules Anthropic's Rust SDK applies when it raises the oldest compiler it supports. Both time periods can be cut short by a security fix, and the rules do not bind pre-releases. Together they form the minimum Rust version policy of the `anthropic` crate, which is currently a public beta.